Someone prototyping a bird-call logging tool in Rust wants the smallest program that compiles and gets one reply from Claude through her AWS account. Anthropic's Rust SDK has a Bedrock platform module for the `bedrock-runtime` endpoint, and a complete request fits in one async `main`:

```rust
use anthropic::{
    platforms::bedrock,
    types::messages::{MessageCreateParams, MessageParam},
};

#[tokio::main]
async fn main() -> anthropic::Result<()> {
    let client = bedrock::ClientBuilder::from_env()
        .region("us-west-2")
        .default_header("anthropic-version", "bedrock-2023-05-31")
        .build()?;

    let model = "global.anthropic.claude-opus-4-6-v1";
    let question = MessageParam::user("Hello, world");
    let params = MessageCreateParams::builder()
        .model(model)
        .max_tokens(256)
        .messages([question])
        .build();
    let message = client.messages().create(params).await?;
    Ok(())
}
```

Three steps happen in order: the client is built, the parameters are assembled, and `create` is awaited. Building the client can fail, so `.build()?` carries a `?`, while the parameter builder's `.build()` has none. The `default_header` call is there because Claude Opus 4.6, like every model numbered 4.6 or lower, requires it.